# Span events in the Claude for M365 OpenTelemetry trace

A span event is a timestamped marker inside a span. Claude for Excel, PowerPoint, Word, and Outlook attach them to the spans sent to a custom collector, which Claude Enterprise organizations and direct-provider deployments (Amazon Bedrock, Google Cloud Vertex AI, Microsoft Foundry, or an LLM gateway) can configure.

| Span | What it records | Lifecycle events |
| - | - | - |
| `agent.query` | A user turn | `exception`, `file_upload` |
| `agent.stream` | A main-conversation model call | `first_token`, `stream_complete`, `stream_error` |
| `agent.tool_execution` | A tool call | `tool_init`, `tool_run`, `tool_result`, `tool_error` |
| `agent.subagent_stream` | A model request a tool makes itself | `exception`, in some cases |
| `agent.compaction` | An automatic summarization | `compaction_start`, `compaction_complete`, `compaction_error` |
| `file.upload` | An uploaded file | `exception` |

On `agent.subagent_stream`, only two failures raise `exception`: a slide's visual check and a PowerPoint slide worker's request. Any other kind of failed request leaves just `error.name` and an error status.

A `file_upload` event stands for one attachment of the turn. It has `file_id`, matching `file.upload.file_id` on the file's own span; `mime_type`, which may not match the browser-reported `file.upload.mime_type`; and `content_category`, one of `image`, `document`, or `other`.

A counter travels as an event too. `office_agent.token.usage` is added to each completed `agent.stream` call, once per token type with a nonzero count, with `token_usage.type`, `token_usage.model`, and `token_usage.token_count`.

Content filtering treats these two events differently. The `file_upload` attributes go to every collector that receives spans. The token event loses its attributes at a collector that gets only some content categories, although the counts remain on the span as `input_tokens`, `output_tokens`, `cache_read_tokens`, and `cache_creation_tokens`.